How long is data kept when a Messages API request calls tools on a remote Model Context Protocol server? It is retained under the standard policy, because the feature involved has no eligibility for zero data retention (ZDR). That feature is Claude Platform's MCP connector, currently in beta, which is configured through `mcp_servers` and an `mcp_toolset` entry in `tools`.